`EnvironmentWorker` is the worker class for self-hosted environments in Managed Agents (beta). The class keeps this name across SDK languages, while its import location differs. Python code imports it from `anthropic.lib.environments`, TypeScript code from `@anthropic-ai/sdk/helpers/beta/environments`, and Go code from `anthropic-sdk-go/v2/lib/environments`.

```python
from anthropic.lib.environments import EnvironmentWorker
```